Helen administers Claude Code policy at a logistics firm. An internal team has built a dispatch assistant on the SDK, and their application passes in its own set of managed rules. Helen wants those rules combined with her policy, and until now she has been copying them across by hand whenever the team changes something.

Claude Code 2.1.133 (May 7, 2026) added a key for this, `parentSettingsBehavior`, which takes `'first-wins'` or `'merge'`. It lets administrators opt the SDK's `managedSettings`, known as the parent tier, into the policy merge. The key is admin-tier, so the decision belongs to Helen rather than to the developers of the assistant. She sets `parentSettingsBehavior` to `'merge'`, and the `managedSettings` supplied through the SDK take part in the merged policy.